**Who decides when pull request reviews run**

A developer who wants Claude to start reviewing a GitHub repository's pull requests, to review at different times, or to review more thoroughly needs help from a particular role. Turning on Claude Code Review, picking when reviews run (repository settings include **Manual**, **Once after PR creation** and **After every push**) and selecting the review level are tasks for an Owner or a Claude Ship admin.